**Q: Okay, so I went into the Claude Code managed settings for our WSL distribution and set `parentSettingsBehavior` to `"merge"` so our Claude Desktop policy would apply. How do I find out whether it took?**

Have the user start a new session. In Claude Desktop 18.19841.0 or later, each time Claude Code starts in WSL for a Code session, Claude Desktop asks it whether it applies your organization's policy values, so a new session gives you a new check.

If Claude Code still answers no and a policy limit is still missing, the session continues and shows the policy message with `wsl:<distribution>` in place of the host. In that case, confirm that you changed the managed settings that this distribution uses.